**The translation batch finished, but its result is rejected**

A localization agent submits a large subtitle batch through an async tool, whose call can return several `tool_result` blocks over time. While the batch ran, threshold compaction on the Claude API (beta, `compact_20260112` edit) produced a `compaction` block, and the app deleted everything before it. Delivering the finished subtitles then returned the `unexpected tool_use_id` error.

The deleted messages were what let the API pair later `tool_result` blocks with the call. When a call's latest result before the block has `status: "running"`, the app passes the block back as usual and keeps all the original messages ahead of it. They stay even after the call ends. The call then accepts its later results normally, whether or not the block holds a summary.

Those messages can go once a later `compaction` block has a summary and no call was running at it.